Reading a single notice that Anthropic sent to an organization takes a GET request to `/v1/compliance/review/notices/{notice_id}`, with the notice's ID substituted for `{notice_id}`. The path sits among the review endpoints of the Claude Platform's beta Compliance API, where the operation is listed as Get Review Notice.